`qemu-system-arm`, `qemu-efi-aarch64` and `virtiofsd` make up the arm64 package set for Claude Cowork's virtualization on Linux, which lets Claude run commands on your computer. Install them yourself if Claude Desktop (beta on Linux) came directly from the .deb file:

```
qemu-system-arm qemu-efi-aarch64 virtiofsd
```

They replace the x64 set, `qemu-system-x86 ovmf virtiofsd`. An installation from Anthropic's apt repository pulls in the QEMU packages automatically.